The Orla connector for Claude, which opens books kept in the Orla bookkeeping service, can read open fraud findings on the people a user pays. A condition applies to this part of its read access: according to Orla's listing, the findings are available for business spaces with counterparty monitoring. A space that is not a business space, or that lacks counterparty monitoring, falls outside that condition.